**`--dev` (MCP Inspector web client)**

`--dev` is a flag defined only by the MCP Inspector's web client, the client that the `mcp-inspector` launcher selects by default. It starts the Vite dev server in place of the pre-built bundle that the web client normally serves. The flag is meant for people working on the Inspector itself. It is not among the flags of the CLI or TUI clients.

```bash
mcp-inspector --web --dev
```